**Regression suite on Claude Managed Agents. Teammates keep editing the agent and my runs pick up their changes. Fix?**

Pin the version when you create each session. Agents in Managed Agents are versioned objects, and the string shorthand `agent: agent.id` resolves to whichever version is latest. An object with `type: "agent"` names the exact version to run. In TypeScript:

```ts
const session = await client.beta.sessions.create({
  agent: { type: "agent", id: agent.id, version: agent.version },
  environment_id: environmentId,
});
```

Here `agent` is the object returned by `client.beta.agents.create()`. Store its `id` and `version` with the suite's settings and pass those values on every run, so each new session uses that version even after newer ones exist.